**Flagging a cut-off answer from a parallel worker**

When a worker's reply runs out of output tokens, Anthropic's Python orchestration mode example for the Claude API still returns the text, with "(warning: subagent response was truncated at max_tokens)" added at the end. Other endings without a tool call return the concatenated text blocks unmarked. A paused turn is different: the reply is already stored in the message history, so the loop simply requests again. A reply that asks for tools has those tools run. All of these decisions in `run_subagent` come from one field, `response.stop_reason`.